**Trying a server against Claude and packaging a local one**

Before publishing a Claude plugin that reaches your product or data, you need its MCP server implemented, with authentication working correctly for Claude's clients, and you need to test it against Claude. The way to try it there is to add it as a custom connector. If the server is a local one, another packaging option exists, called a desktop extension.